Priya covers mid-cap biotech for a small fund. Before a Phase III readout, she usually emails the trial protocol to a scientist friend, builds a spreadsheet from the annual report herself, and skims the patents last. The three pieces never quite meet, and she worries about the places where they depend on each other.

Claude Opus 5.5 fits this work because it runs due diligence across SEC filings, clinical trial protocols and patent documents at once. It evaluates the science, models the financials and reasons through the dependencies between the documents. Priya uploads the 10-K, 10-Q, proxy, trial protocol and patent filings together, then asks Claude to evaluate the science and trial design and to build a risk-adjusted pipeline valuation. Claude is a research tool rather than a financial advisor, so she should consult a qualified financial professional before making an investment decision.